At a beekeeping supply co-op, a product-description generator uses Claude on Amazon Bedrock under a named AWS profile. Its launch script reads the location setting out of that profile and exports it as an environment variable, a workaround the maintainer would like to retire.

The `anthropic` Python SDK 1.x makes that possible. `AnthropicBedrock` and `AsyncAnthropicBedrock` must have a region on 1.x, and the client's `aws_profile` is now honoured when the region is looked up. A region configured in the profile is enough to construct the client without a `ValueError`.

The profile is consulted last, so it decides only when `aws_region=` is not passed and neither `AWS_REGION` nor `AWS_DEFAULT_REGION` is set. The maintainer can drop the export line, then confirm that the profile has a region and that no leftover variable takes priority over it.